**Q: What exact format should I tell the agent to output so the Claude Agent SDK email-agent demo turns its suggestion into a button?**

A JSON object with an `actions` array. The system prompt text in the demo's Actions Specification (v2) shows the agent this example:

```json
{
  "actions": [
    {
      "templateId": "send_payment_reminder_acme",
      "label": "Send payment reminder to ACME Corp for Invoice #2024-001",
      "params": {
        "invoiceNumber": "INV-2024-001",
        "amount": "$5,000",
        "dueDate": "December 15, 2024",
        "daysPastDue": 15
      },
      "style": "primary"
    }
  ]
}
```

The entry names the template to use in `templateId`, the button text in `label`, the values for the operation in `params` and the button type in `style`. The agent includes this in its response to the user, and the system automatically renders the actions as clickable buttons.